**Briefing: Claude's general availability on Amazon Bedrock (September 28, 2023)**

**What was announced.** Anthropic stated on September 28, 2023 that Claude was generally available on Amazon Bedrock. The practical effect was that every customer of Amazon Web Services (AWS) could build with Claude.

**The service involved.** Amazon Bedrock is a fully managed service. It gives AWS customers secure cloud access to foundation models, along with tools for building generative AI applications.

**A feature in preview.** Agents for Amazon Bedrock was available in preview on that date. It could orchestrate and perform API calls by using AWS Lambda functions, and Anthropic said its own team had been instrumental in developing it.

**A planned offering.** Anthropic also pointed to plans it had recently shared to offer secure customization and fine-tuning of Claude models through Amazon Bedrock. By Anthropic's account, the technique optimizes Claude's performance with the expert knowledge and proprietary data of AWS customers, which drives more relevant results while limiting the potential for harmful outputs. Anthropic described this in the future tense, as something it would offer.

**Adoption so far.** The integration with Amazon Bedrock had first been announced in April. Anthropic reported that since then Claude had seen strong organic adoption from leading enterprises, and it named LexisNexis, Lonely Planet and Ricoh USA among them.